An inventory assistant for a warehouse runs on the Anthropic Python SDK tool runner, which handles Claude's tool-call loop. Its developer already put a compaction edit in `context_management` so long chats would be summarized. Now he also wants a fresh summary at each shift change, and wonders whether both can run together.

They cannot on one runner. On-demand compaction (Claude API beta `compact-2026-09-04`) has Claude summarize a conversation when the application asks; on the runner, the call is `compact_before_next_turn()`. The runner assembles that request from its own parameters and omits `context_management`, which cannot be combined with `compaction` on a single request. While `context_management` holds a compaction edit, the runner is unable to compact on demand.

He picks one kind per runner. For shift-change summaries, he removes the compaction edit from `context_management`, creates the runner with the beta, and calls `compact_before_next_turn()` when a shift ends.